Counting key events in AWS CloudTrail will not give you a workspace's request count. On Claude Platform on AWS, where Enterprise Frontier Safeguards is in beta, a customer-managed key is not called in the log once per request, so a mismatch between the two totals is normal. What the log does show, after your key has taken effect, is calls named `Encrypt` or `Decrypt` on that key.